Halfway down a long list of menu descriptions, a restaurant group decides that the copy should switch to British spelling. The developer of the menu-writing tool tries to rewrite the agent's standing instructions on the live conversation and finds no way to do it.

In Claude Managed Agents (beta), the agent's configured `system` field is fixed for the whole lifetime of a session, and a session update can change only `tools` and `mcp_servers`. The route for new system-level guidance is a `system.message` event sent to the existing session. It appends guidance; the original `system` text remains in place. This works only on models that support the event, so the developer should confirm support for the session's model first. If a different `system` value is known ahead of time, it can be supplied as an agent configuration override when the session is created.